Four areas of an AI-assisted skill contribution need review by a human: security practices, business logic, real-world gotchas and technical accuracy. That list comes from the contributing guide for the Zoom plugin, a partner-built Claude plugin for planning, building and debugging Zoom integrations. The guide is the file `partner-built/zoom-plugin/CONTRIBUTING.md` in anthropics/knowledge-work-plugins on GitHub, and it is titled "Contributing to Zoom Developer Platform Agent Skills."